Owen is launching an IT careers initiative for an economic development agency. His draft request to Claude calls it a "training program", and he suspects the resulting plan would fit any organization and help none of his staff.

For a tech workforce program toolkit, specific details matter. Owen should describe the actual model, for example 20-week virtual instruction + paid corporate internships + industry certifications. He should also include the commitments his employer partners have made, the wraparound services (support offered to participants alongside the training) that the program provides, and realistic outcome targets. Given this specificity, Claude produces frameworks grounded in implementation reality instead of abstract concepts. Owen replaces the generic label with a paragraph on how his program really runs, then asks Claude for the Excel toolkit.